**The 4096 and 16384 character limits on MCP text in Claude Code**

By default, Claude Code limits the MCP tool descriptions and MCP server instructions it passes to the model to 4096 characters, and allows 16384 for the description of a tool loaded through tool search. From v2.1.280, one number can stand in for the pair, set with `CLAUDE_CODE_MAX_MCP_DESCRIPTION_LENGTH`. Because it substitutes for both, a value such as 8192 raises the first limit and lowers the second. An entry that isn't a positive whole number in plain digits leaves the defaults in force.

```json
{
  "env": {
    "CLAUDE_CODE_MAX_MCP_DESCRIPTION_LENGTH": "20000"
  }
}
```